A solutions architect at a services firm serves one client on Amazon's cloud and another on Google's, and he wants to offer both the same AI model without asking either to switch.

JAKALA, a Milan data and AI company, handles this by using whichever surface matches each client's infrastructure: Claude on Amazon Bedrock, Claude on Google Cloud Agent Platform, or the Claude Platform directly with the API. In Anthropic's case study, Marco Di Dio Roccazzella, Global Managing Director of JAKALA's Data and AI Business Line, explained why: "Most of our enterprise clients have already settled their AI procurement, security review, and data-governance frameworks around AWS or GCP. Going through Bedrock or Google's Agent Platform meant we inherited those controls. In regulated verticals, this collapsed a process that historically took months into weeks."